On Monday, Wei updated the relay that carries his team's Claude Code session traffic. By Tuesday, sessions were hitting TLS failures when they reached an internal package server that had worked the week before. He is about to roll the update back.

Claude Code's self-hosted Agent Proxy has a setting tied to TLS failures with a new or updated proxy: `SELF_HOSTED_AGENT_PROXY_DISABLE_STRONG_TLS`. Its default is `false`. When it is `true`, the Agent Proxy uses the TLS key exchange of earlier proxy releases.

```bash
export SELF_HOSTED_AGENT_PROXY_DISABLE_STRONG_TLS=true
```

The change applies on both sides of the proxy: with the hosts that it connects to, such as Wei's package server, and with the programs that run in sessions. Because the Agent Proxy reads its environment variables when it starts, Wei restarts it before he tests the connection again.